Beta Service is the status of Claude Platform OAuth, and Linked billing, which lets a customer's Claude organization pay for its usage of a developer's app, falls under it. The term means prerelease software. It is provided under the developer's agreement with Anthropic, such as the Commercial Terms of Service, together with the Service Specific Terms. While the beta lasts, endpoints, parameters, and behavior can change. Anthropic also warns that the service might not be suitable for production use.